A staff-scheduling tool for restaurants sends its requests to Claude Opus 5.5 without any thinking setting and retries refusals on Claude Opus 4.8. The developer sees that the retried schedules arrive with no reasoning behind them, so he adds a thinking setting to the retry. Now the credit for the refusal can't be redeemed.

Both symptoms have one fix. Claude Opus 4.8 runs without thinking when a request has no `thinking` field. A retry that sends a fallback credit token must match the refused request, and adding `thinking` only on the retry fails that match. The setting belongs on the first request too:

```json
{"thinking": {"type": "adaptive"}}
```

With this field on both the Claude Opus 5.5 request and the Claude Opus 4.8 retry, the fallback model keeps thinking and the `thinking` field no longer breaks the token's match.